Claude Code 101 is the introductory course about Claude Code on Claude Academy, listed as the place to start. The course teaches three things: what Claude Code is, how it works, and the core workflows for getting real work done with it. Claude Code itself is Anthropic's agentic coding tool that lives in the terminal.